The weekly-prep-brief skill in the partner-built Common Room plugin has two research levels below Full, both defined in its briefing guide. Standard depth applies to a routine call with a mid-market customer and consists of abbreviated account research plus the key attendee. Minimal depth applies to a quick check-in with a small account, for which Claude is to write 3-4 bullets and cover a single attendee.